**Does Claude Code have any protection against wiping my home folder with rm?**

It does, through what Claude Code calls critical paths. These are directories that it guards against `rm` and `rmdir` commands, for example the filesystem root, your home directory and the directory you're working in. Before such a command runs, Claude Code inspects it and looks at whether the target is one of those directories.

Don't treat this as a guarantee. The check can fail to spot some commands, so it is no substitute for a control enforced by the operating system. Sandboxing is such a control: with it, the operating system limits which paths Bash commands can write to.